The Nansen plugin for Claude requires users to sign in with a Nansen account. It offers 16 tools in two groups. Thirteen are data tools, which are read-only and use Nansen API credits. The other three are feedback tools; these are free, and the plugin's marketplace listing states that they cannot trade or move funds.